**Switching from another coding agent. Any way to bring over my MCP servers and commands, not only the instructions?**

Use `/import` in Claude Code. It brings a supported coding agent's configuration across in two parts. Instruction files such as `AGENTS.md` are appended to the matching `CLAUDE.md`, the markdown file of persistent instructions that Claude reads at the start of every session. MCP servers, commands, subagents, and skills are carried over as well.

The appended instructions are a one-time copy, not a live link. If you want `AGENTS.md` to stay the one file that all your tools share, put an `@AGENTS.md` import in a `CLAUDE.md` next to it instead of relying on the copy.